**Any way to get a token count for a file without Claude generating a reply?**

Yes: `count_tokens`. The Claude API provides it for measuring how many tokens a prompt or a file contains, and it returns the count without running inference, so the model does not produce an answer as part of the call. That makes it the tool for estimating a cost baseline from code, where you need the size of a system prompt or a reference document. A count alone is not a price. To turn it into dollars, take the per-model rate from Anthropic's Pricing page, and remember that counting one prompt does not capture how history grows in a multi-turn conversation.